An error log may show a rejected request whose message recommends `"thinking.type.enabled"` with `"budget_tokens"` for extended thinking and notes that thinking falls back to adaptive mode when unspecified. That advice follows an opening sentence that reads `"thinking.type.disabled" is not supported for this model.` The status is 400 and the type is `invalid_request_error`. The request behind it carried this setting:

```json
{
  "thinking": {"type": "disabled"}
}
```

This wording comes from the Claude API when the target is Claude Mythos Preview, a model that always thinks.